A developer who wants Claude to run shell commands might write a tool definition by hand, with a description and an `input_schema`, and call it `"bash"`. The Claude API accepts that as a user-defined tool like any other, so the built-in behavior that the developer was hoping for is missing. That behavior belongs to the Anthropic-defined bash tool, which is requested as `{"type": "bash_20250124", "name": "bash"}` with no custom schema attached.